**Why a deleted rule would come back**

Deleting a network rule from a profile's `policy.yaml` is not enough to keep it gone in the openshell-policy reference of anthropics/claude-quickstarts. Every approved grant stays in the agentpolicy ledger, and promote, which proposes additions to the starting policy from what sessions used, would offer the rule at its next run. The fix is to list the destination so that promote skips each grant reaching it, however the rule is named or spelled, and so that a new proposal for it waits for a person. That list is `revoked.txt`, and an operator gives a destination back by deleting its line.